Taking a Claude Code session off the list does not delete its conversation, which is kept and can be found with this command:

```bash
claude --resume
```

Claude Code 2.1.323 made this explicit on November 12, 2026, by replacing the language of deletion with removal from the list. The new wording went into the agents view and into the `claude rm` command.